**Q: My MCP App forwards pasted text to Claude, and some of it has hidden characters. Will that be a problem? I also have users who write in Hindi and use lots of emoji.**

Hidden characters can be a problem. A message that your MCP App sends with `app.sendMessage` should leave out invisible characters, such as soft hyphens and zero-width spaces, and Claude can refuse a message that includes them. The exception covers invisible characters that Claude recognizes as part of an emoji or a writing system. Persian, Hindi and Thai are examples of such writing systems. For your app, remove stray soft hyphens and zero-width spaces from pasted text before sending, while invisible characters that Claude recognizes as part of Hindi text or an emoji can stay.